**Decision Guide: Which Sentry Connector Tool Fits the Job?**

The Sentry connector for Claude lists 20 tools in its Claude marketplace entry. This guide starts from what a user wants to do in Sentry and points to the tool whose name fits.

**The goal is to find something that exists.** For organizations, teams or projects, the tools are `find_organizations`, `find_teams` and `find_projects`. Problems in an application call for `find_issues` or `find_errors`. Releases, tags, transactions and DSNs have `find_releases`, `find_tags`, `find_transactions` and `find_dsns`. The lookup tools also include `whoami`.

**The goal is more detail.** An issue's details are covered by `get_issue_details`, and an event's attachment by `get_event_attachment`.

**The goal is to make something new.** Three tools create objects in Sentry: `create_team` for a team, `create_project` for a project and `create_dsn` for a DSN.

**The goal is to change something already there.** Two tools handle updates, `update_project` for a project and `update_issue` for an issue.

**The goal is analysis or reading.** The last three tools are `analyze_issue_with_seer`, `search_docs` and `get_doc`.

The groups add up to the full list. Twelve tools look things up, counting the nine `find_` tools, `whoami`, `get_issue_details` and `get_event_attachment`. Five tools create or update, and the three analysis and documentation tools bring the total to 20.